A video-game studio generates character dialogue through Claude Models on Google Cloud (Anthropic managed). Its finance bot needs token counts and dollar figures, and the developer assumes the first step is to obtain an Admin API key.

On this platform that step is unnecessary. The Usage and Cost Analytics API (in beta) offers both of its endpoints here, called through the organization-level base URL with Google Cloud credentials instead of an Admin API key.

Each endpoint has its own IAM permission:

- `/usage`, which reports token counts and request counts, needs `usageAnalytics.list`.
- `/cost`, which reports cost in USD, needs `costAnalytics.list`.

Because the bot wants both kinds of figure, the Google Cloud identity it runs as needs both permissions. A second tool that charts only token volume would need just `usageAnalytics.list`.